**Single-shot Q&A service on Claude: fixed reference text, then a fresh timestamped question per call. Will top-level `cache_control` handle it?**

Not in that structure. A top-level `cache_control` field turns on automatic caching, which sets the breakpoint on the last cacheable block. For you that's the timestamped question, which differs on every call, so the hash never matches and nothing was written at the reference text for the lookback to find. Use an explicit breakpoint on the last static block instead:

```json
{
  "model": "claude-opus-5-6",
  "max_tokens": 1024,
  "system": [
    {
      "type": "text",
      "text": "<reference text>",
      "cache_control": { "type": "ephemeral" }
    }
  ],
  "messages": [{ "role": "user", "content": "<timestamp and question>" }]
}
```

Automatic caching is best suited to multi-turn conversations with a growing history.